Some of Ingrid's runners will reach the Claude Code proxy by host name and others by IP address. She needs a certificate that covers both.

On the self-hosted Agent Proxy, runners and sessions connect to the listener, whose certificate and key are PEM files. The certificate must allow `serverAuth` and list every address that runners connect to in its subject alternative names: a `DNS:` entry for the name, an `IP:` entry for the address. It is signed by the serving CA, whose own certificate is a CA (`basicConstraints=critical,CA:TRUE`) that allows certificate signing.

Ingrid sets both `SELF_HOSTED_AGENT_PROXY_TLS_CERT_FILE` and `SELF_HOSTED_AGENT_PROXY_TLS_KEY_FILE`. Neither file is needed when the listener is on a loopback IP address, or behind a TLS terminator, meaning a load balancer or proxy in front that ends TLS.